**We feed very long documents to Claude Opus 4.7, and I'm nervous about touching the context header. If I delete it when we switch to Claude Opus 5.6, do we end up with a smaller window?**

You keep the whole window. The context window on Claude Opus 5.6 is 1M tokens, and the model serves all of it without a beta header. Deleting the header is the recommended change for Messages API applications that come from Claude Opus 4.7 or Claude Opus 4.6: remove any header that you send for the context window. If you start from Claude Opus 4.6, also recheck your token estimates, because the same text can take up to about 35 percent more tokens on Claude Opus 5.6.